**Is private vulnerability reporting only on the MCP spec repo?**

No. Private vulnerability reporting is enabled on the Model Context Protocol (MCP) specification repository and also on every official MCP SDK and project repository. A bug in an official SDK can therefore be reported on that SDK's own repository. Open a private advisory on whichever repository is affected, at `github.com/modelcontextprotocol/<repo>/security/advisories/new`, where `<repo>` is the repository's name. Keep the report out of public issues, discussions and pull requests, which must not be used for security issues.